Under interleaved thinking, Claude reasons between tool calls, and that changes what an edit to the conversation costs in caching. More thinking blocks end up between the tool results than when Claude thinks only at the start of its turn. As a consequence, dropping or clearing one of those blocks invalidates more of the cache. When returning a tool result, send Claude's previous response back whole, with its thinking blocks included.